Wind forecasts change while a skipper chats with a sailing route planner on Claude Opus 5.5. The developer rewrites Claude's opening instructions with each update and loses all reuse of earlier turns.

Claude API prompt caching matches from the start of the prompt, so changing context belongs late in `messages`; a message added at turn 5 invalidates nothing before turn 5. A mid-conversation system message does this with no beta header:

```json
{"role": "user", "content": "Is the northern route still sensible?"},
{"role": "system", "content": "Updated forecast: wind southwest, 18 knots."}
```

It is text-only, cannot be `messages[0]`, must follow a user message (or an assistant message ending in server-tool use), and must be last or followed by an assistant turn. Support depends on model and platform, and Claude Sonnet 5 lacks it. Where it is unsupported, the forecast goes as text in a user message.